**Where the MCP Events specification is published**

Anyone looking for the published specification of the Model Context Protocol (MCP) Events extension will find it under `specification/beta/events/` in the official `ext-events` repository. Incubation takes place in a different repository, `experimental-ext-triggers-events`. SEP-3415 (created 2026-10-05) records the owner as the body first known as the Triggers & Events Working Group, now named the Tasks and Events Working Group.